A tutoring app lets students type follow-up questions while the agent is still answering. Amara, its developer, sees that after a student hits Stop mid-answer the agent carries on and covers three follow-ups in a single reply.

The TypeScript Agent SDK's interrupt receipt shows what will happen. On Claude Code v2.1.205 or later, `interrupt()` resolves with an `SDKControlInterruptResponse` whose `still_queued` array lists the UUIDs of user messages pending when the interrupt arrived. It covers messages still in the queue, plus any that Claude Code had already taken off the queue for the next turn.

Once the session's first turn has started, Claude Code processes the listed messages after the interrupt unless they are cancelled first, and it can merge several into one turn. Amara marks those messages as still pending and stops expecting one reply per message.